Claude's 20-block lookback window explains how byte-identical payloads can still miss the prompt cache. If one turn appends more than 20 positions, the previous cache entry falls outside the window, and every Claude API request rewrites the whole conversation to cache. A run of parallel tool calls collapses to a single position in this count. Payload diffs and cache diagnostics reveal nothing here, so the turn's shape has to be examined directly.